You press `Up` in Claude Code to retrieve what you queued, and one entry stays listed with a `!` in front of it. That happens when the input box contains text or when something else is also queued; the entry then remains and executes once the turn is over. With an empty box and an otherwise empty queue, the entry comes back and the input box changes to shell mode. This rule applies specifically to queued `!` shell commands.